**With no `version_id` on a Claude Docs document, what am I supposed to pass to download it?**

Pass the artifact's ID to a different endpoint. The Claude Enterprise Compliance API lists Claude Docs documents through List code artifacts, where each has `artifact_type` set to `claude_docs`, an empty `versions` list and a `null` `published_version_id`. Those empty values are expected for this type. To get the document's current text, call:

```
GET /v1/compliance/apps/code/artifacts/{artifact_id}/content?multi_file_format=zip
```

The response is a ZIP archive containing one Word (.docx) file for each tab that holds text. It leaves out comments, uploaded files and edit history, so what you receive is the text as it stands now. Downloading Claude Docs through the Compliance API is in beta.